**Pull request description: move the summarizer from fast Claude Opus 5.5 to standard-speed Claude Opus 5.6**

**Why.** Our summarizer runs Claude Opus 5.5 in fast mode, the option requested with `"speed": "fast"`. Fast mode isn't available for Claude Opus 5.6 on our main platform, where that setting would return an error. Teams on Claude Opus 5.5 or Claude Opus 5 in this position can use Claude Opus 5.5 or go to standard speed. We chose standard speed.

**Messages API body, before:**

```json
{
  "model": "claude-opus-5-5",
  "max_tokens": 4096,
  "speed": "fast",
  "messages": [{ "role": "user", "content": "..." }]
}
```

**After:**

```json
{
  "model": "claude-opus-5-6",
  "max_tokens": 4096,
  "messages": [{ "role": "user", "content": "..." }]
}
```

The model ID changes and the `speed` line disappears, while `max_tokens` and `messages` are untouched. Our HTTP client also attached the `fast-mode-2026-02-01` beta header, which this change deletes.

**Claude Managed Agents.** The nightly digest agent kept `speed` in its `model` object, and that field is now gone. Reviewers of the Go and C# services should look for the capitalized names `Speed` and `Model`.

**Microsoft Foundry.** Editing the request doesn't set the speed there, because the deployment does. The archive service now points at a `claude-opus-5-6` deployment for standard speed. The live captioning service still wants fast mode, so it keeps its `claude-opus-5-5-fast` deployment and is outside this change.